Jun's script flags a strange record: an address in the Claude Desktop setup supposedly changed, yet the old and new values match.

```json
{
  "setting": "inference.credential.oidc.issuer",
  "previous_host": "login.example.com",
  "host": "login.example.com"
}
```

This is a normal `endpoint_changes` entry on the Compliance API's `claude_desktop_deployment_configuration_updated` activity, which logs updates to the organization's Claude Desktop deployment configuration. Both fields hold only a lower-case host name or IP literal, with the port when it is not 443, and never a path or query string. They are equal when another part of the URL, such as a tenant path, changed.

Empty strings need care too. `previous_host` is empty when the setting was not set before, and `host` is empty when the update removed the setting. Either one is also empty when its value has no recognisable host name, so Jun cannot read an empty `host` as certain removal.